**We have piles of customer feedback in Craft.io and nobody has time to sort it. Does the Claude integration only log new feedback, or can it make sense of what's already there?**

It does both. Craft.io's listing in the Claude marketplace describes a feedback triage capability that submits, updates and analyzes customer feedback. The analysis has three stated aims: surfacing feature requests, clustering themes, and connecting insights directly to work items. In practice that means Claude can add a new piece of feedback, edit an existing one, group feedback by theme, and link what it finds to the relevant work items in your Craft.io backlog.